**I'd love to show users a tool call's arguments while Claude is still writing them. Is there a feature for that, and can I just parse each piece as JSON when it arrives?**

The feature is fine-grained tool streaming on the Claude API, which streams tool inputs as they are written. Parsing needs more care than you describe, though. Since you receive the input while it is still being produced, your client has to handle JSON that is partial or invalid, and it can't assume that what has arrived so far will parse. Build that handling in from the start. The Fine-grained Tool Streaming documentation page explains how to deal with invalid or partial JSON and lists the feature's availability.